**Seeing which repositories a Claude Tag Bundle gained or lost**

Write access changes on a Claude Tag Bundle are reported by repository name in `repos_added` and `repos_removed`, and by GitHub ID in `repo_ids_added` and `repo_ids_removed`. Repositories that became read-only, or stopped being so, are reported by ID in `read_only_repo_ids_added` and `read_only_repo_ids_removed`. Long lists can be cut: check `repos_truncated` for write access and `read_only_repo_ids_truncated` for read-only changes. The Activity Feed groups these fields by GitHub organization, one item for each organization affected, in `github_access_changes` of the `ccr_agent_proxy_profile_updated` event. Only Claude Enterprise organizations can use the beta Claude Tag API.